The label on a document can be enough to decide whether an upload is accepted. A Claude Enterprise organization's AI security server reads the file's Microsoft Purview sensitivity labels (MIP labels) and returns allow or deny, with no need for an Owner to turn on **Send file content**. Some uploads, and some other paths by which content gets to Claude, fall outside this check. The use case is known as a sensitivity label check, and it runs on the file checks (beta) of Inference hooks.